# Scopes, lifetimes and formats of MCP access tokens

An access token for an HTTP-based MCP server has three properties that matter when configuring the OAuth authorization server: what it permits, how long it lasts, and how it is verified.

A scope is a named permission. The operator defines one, such as `mcp:tools`, and makes it available to the clients that will connect. Some products prefix scope names, and then the full prefixed name is used wherever `mcp:tools` would appear. Where several scopes exist, `scopes_supported` lists just those needed for basic use.

A client may hold a valid token that lacks a scope. The MCP server should reply `403 Forbidden` and name what is missing:

```http
HTTP/1.1 403 Forbidden
WWW-Authenticate: Bearer error="insufficient_scope",
                         scope="mcp:tools",
                         resource_metadata="https://your-server.com/.well-known/oauth-protected-resource/mcp"
```

The client should respond with step-up authorization, a new authorization request that combines the challenged scopes with the ones it asked for previously. It should limit how often it retries.

Lifetime bounds the damage from theft. Whoever steals an access token can use it until expiry, which is why access tokens should be short-lived. Many MCP clients are public clients, meaning they have no secret. The authorization server must accept them and must rotate their refresh tokens, and `none` should be among its `token_endpoint_auth_methods_supported`.

Format determines how the MCP server checks a token. MCP's TypeScript, Python and C# example servers work only with signed JWT access tokens. With any other format the server needs a different method of validation, for instance an introspection endpoint or a vendor SDK.